Priya leads a small engineering group that has decided one AI agent is no longer enough for its internal tooling. At the whiteboard she faces an open question: who should do what?

Anthropic's article "Building multi-agent systems: When and how to use them" (January 23, 2026) calls this the most important design decision when adopting a multi-agent architecture, meaning several LLM instances running with separate conversation contexts. Its answer is context-centric decomposition: divide work between agents by the context each piece needs, not by the type of work. Anthropic says it has observed teams frequently making this choice incorrectly, and the resulting coordination overhead negates the benefits of multi-agent design.

In practice, Priya lists the pieces of work, notes what information each one depends on, and draws agent boundaries around those needs instead of around job titles.